**My notes on Dreams are from October 2026 and don't list Claude Fable 5.2. Still unsupported?**

Your notes predate the model. Claude Fable 5.2 (`claude-fable-5-2`) launched on November 9, 2026, and Dreams gained support for it the same day. Dreams was a research preview on Claude Platform at that point.

The November 9 announcement about Dreams named Claude Fable 5.2 alone and did not mention Claude Mythos 5.2, which launched alongside it. For the complete list, see the supported models in the Dreams documentation. Claude Fable 5.2 also came with a condition of its own: it required 30-day data retention and wasn't available under zero data retention unless expressly authorized by Anthropic.